Not every developer wants to assemble a first Claude API project from nothing. Some would sooner pick up an application that has already been built with the API and is deployable. Anthropic keeps applications of that kind on GitHub, at https://github.com/anthropics/claude-quickstarts, which is the repository anthropics/claude-quickstarts. Among the Claude Platform learning resources, this collection goes by the name Quickstarts.